**When my `search_database` tool times out, I return an empty string to Claude and hope for the best. Is there a proper way to signal failure in the Claude API?**

There is. Send a tool result as usual, but set `"is_error": true` on it and include an informative error message. An empty string tells Claude nothing about what went wrong, whereas a message like "Search timed out: the query matched too many rows" describes the failure. Given an error result, the typical pattern with tool use on the Claude API, for example with Claude Opus 5.6 (`claude-opus-5-6`), is that Claude acknowledges the problem and then either tries a different approach or asks for clarification. That is the usual behavior, not a guarantee for every turn.